A small studio building a mobile chess trainer sees its test folder swelling. Its Claude Fable 5.1 coding agent checks its work with throwaway scripts, then commits them beside the real tests.

Claude Fable 5.1 can commit more test files than a change warrants, and an explicit instruction curbs this. These lines come from the recommended scope prompt:

```text
Verify your work however you like; scratch scripts and quick checks need not be kept. Commit tests only where the task asks for them or this repository already keeps tests for this kind of change, sized like the neighboring test files — roughly one focused test per stated behavior — and don't turn scratch checks into additional permanent test files. This is about extras only: implement every behavior the task asks for, completely.
```

The agent remains free to verify as it likes. Tests are committed in two cases only: on request, or where the repository already tests such changes. The final sentence confines the limit to extras, so each requested behavior still has to be built in full.